Two toolset entries are exceptions to strict tool use, the Claude API feature that makes tool inputs follow a JSON Schema. The computer use entry, `computer_toolset_20260801`, does not accept `strict: true`, and neither does the browser use entry, `browser_toolset_20260801`. Setting the property on either one causes the request to be rejected, so it should be left off both entries.